**Worked example: reviewing a helper for the Anthropic C# SDK**

Suppose a pull request to anthropics/anthropic-sdk-csharp adds a helper that emits a feature needing a beta flag. A reviewer applies the repository's contributor guide, CLAUDE.md, and finds four problems. Names such as `Prop`, `cond` and `x` are placeholders.

**The conditional property.** The helper builds its request with:

```csharp
Prop = cond ? value : null
```

Most optional properties simply ignore a `null` assignment. If `Prop` is one the OpenAPI spec marks nullable, as `ContextManagement`, `CacheControl` and `Container` are, the wire request contains `"prop": null`, which the Claude API may not treat the same as leaving the property out. Because request models are immutable, the fix is to build the request once and use `with` for the conditional addition.

**The enum check.** The helper compares the result of `ToString()` to a wire value. That method yields JSON, quotes included, so the reviewer asks for `x.Raw() == "wire_value"` or `x.Value() == Enum.Member`. The reviewer also notes that `Value()` is an undefined member, impossible to re-serialize, when the SDK does not know the value.

**The header.** The helper overwrites `anthropic-beta`. That header, like the helper-telemetry header, is a comma-joined set, so values are appended and de-duplicated using the merge helper in `Anthropic.Core`. A second header line would also be wrong, and only a single `User-Agent` is kept. The helper should add its beta flag automatically, merged with the caller's `Betas`.

**The escape hatches.** The code uses the null-forgiving `!` and exposes a mutable collection through a read-only interface. Bypasses like `!`, casts, `object`/reflection or raw JSON in place of typed models usually signal a need to restructure, for instance by pattern-matching once. The collection can be cast back, so it needs a wrapper such as `ReadOnlyDictionary` (the `SseAggregator` precedent) or one of the frozen collections the models use.